**Q: When streaming a Claude Messages API reply that uses web fetch, must I open a second connection or poll to collect the page?**

A: Neither. Events for the web fetch tool, which retrieves webpages and PDFs for Claude, arrive in the same stream as Claude's text. Keep reading the one you already have open.

The sequence has a gap in it. Claude's decision to fetch appears as a `server_tool_use` block, the URL streams in as a delta, and then the stream pauses while the fetch runs. That pause is expected. Once the content has been retrieved, a new `content_block_start` event delivers a block of type `web_fetch_tool_result`, which holds the fetched URL and document. Claude's response then continues in that same stream.